**Q: Our internal servers use a private certificate authority that depends on cross-certificates signing each other in a loop. Is there a way to make Claude Code keep those?**

Yes. Claude Code 2.1.316 (October 31, 2026) added the `CLAUDE_CODE_DISABLE_LOOPED_CROSS_CERT_DROP` environment variable. It keeps system cross-certificates that certify each other in a loop, and it was added for servers whose private CA (certificate authority) needs one of those certificates, which is the setup you describe. The same version also improved SSL certificate errors to name the likely causes, among them a server that leaves out an intermediate certificate, along with the fix for each. Read that error text first to confirm what is actually failing.